**A planning conversation about Claude in Microsoft Foundry**

*A platform lead and a developer discuss a nightly job that classifies product reviews.*

**Developer:** I planned to submit the reviews through the Message Batches API.

**Lead:** Claude in Microsoft Foundry doesn't support it. Foundry covers most Claude features, but that API is an exception, whichever hosting option you choose.

**Developer:** What else is out? I also wanted the job to look up model names through the Models API at startup.

**Lead:** The Models API is unsupported on Foundry too. So are the Admin API, the Compliance API, the Advisor tool, and Claude Managed Agents.

**Developer:** Then I'll send ordinary requests with `client.messages.create` in Python. We haven't settled on hosting yet. Which models leave that decision open?

**Lead:** A deployment can be hosted on Azure or hosted on Anthropic, and eight models come both ways. In the Haiku family, that's Claude Haiku 5.5 and Haiku 4.5, with default deployment names `claude-haiku-5-5` and `claude-haiku-4-5`. For Sonnet, it's Claude Sonnet 5.6, 5.5 and 5, named `claude-sonnet-5-6`, `claude-sonnet-5-5` and `claude-sonnet-5`. For Opus, it's Claude Opus 5.5, 5 and 4.8, named `claude-opus-5-5`, `claude-opus-5` and `claude-opus-4-8`.

**Developer:** I'll start with Claude Haiku 5.5. What should the job log for each call?

**Lead:** Log two response headers, `request-id` and `apim-request-id`. Foundry includes them for debugging and tracing, and the second one is the Azure API Management identifier.

**Developer:** Would one of them do for a support request?

**Lead:** Provide both. Together they help the support teams find and investigate the request quickly across the Anthropic and Azure systems.